An infrastructure lead at a drone-mapping company assumes that hosting Claude data in his own S3 bucket means handing Anthropic one broad set of permissions. The Terraform setup for Enterprise Frontier Safeguards (EFS) on Claude Platform instead splits work on retained data among five narrow IAM roles:

- **ingest** writes under `slab/` and `media/`.
- **read** reads and lists `slab/`, `media/` and `slab-manifest/`.
- **maintenance** reads, writes and soft-deletes objects in those three folders and reads inventory reports under `inventory/`. It never removes an object version.
- **media-erasure** lists `media/` and permanently deletes object versions there, and does nothing else.
- **verify** writes, reads and deletes test objects under `verify/`, reads the bucket configuration and may read the inventory report manifests under `inventory/`.

Each of these grants also holds under `safeguards-data/`. Two further roles handle transcripts and review files.